**One-off command versus a tested script in `scripts/`**

A one-off command in an Agent Skill is a call to an existing package written directly in the `SKILL.md` instruction file. It works well when a tool is invoked with a few flags, as below. The skill's `scripts/` directory, which holds bundled executable scripts, is the more reliable home once a command has become complex enough that it is hard to get right on the first try. At that point the logic belongs in a tested script.

```bash
npx eslint@9 --fix .
```